`docs:write:import` and `docs:read:export` are the two minimum Zoom Docs MCP OAuth scopes listed in the zoom-mcp runbook of the partner-built Zoom plugin for Claude. The first permits creating a new file by import, and the second permits reading file content in Markdown format. Zoom Whiteboard uses a separate scope set, which the plugin documents in `whiteboard/SKILL.md`.